**Sending Claude Desktop logs and metrics to an OpenTelemetry collector**

OpenTelemetry logs and metrics from a third-party (3P) Claude Desktop deployment go to a collector address that the administrator configures; with a blank address, this export is disabled. The collector also receives telemetry from Code sessions in WSL or on an SSH host. That telemetry carries the OS login name from the computer running the app as `process.owner`, plus `enduser.id` except when `endUserAttribution` is off. The address belongs in the string key `otlpEndpoint`, shown as "OTLP endpoint" and supported from version 1.2581.0.